Someone who has a website URL and a brand kit and wants popups built from them can use a plugin from the Claude marketplace for that job. The listing describes turning those two inputs into popup design, popup copy and HTML previews that are mobile-ready. That plugin is Popups Design & Copy - Automations.app.